**Finding out what kind of block a beta Claude response contains (C#)**

A reply from `client.Beta.Messages.Create` is a read-only list of blocks, and any block can be one of 18 kinds, among them text, tool use and compaction. To handle a particular kind in the Anthropic C# SDK, call the method named `TryPick` plus the variant name and test its result. These methods belong to the union type `BetaContentBlock`, and the list that holds the blocks is `BetaMessage.Content`, typed `IReadOnlyList<BetaContentBlock>`.

```csharp
IReadOnlyList<BetaContentBlock> blocks = resp.Content;
foreach (var block in blocks)
{
    if (block.TryPickCompaction(out BetaCompactionBlock? compaction)) { /* compaction */ }
    else if (block.TryPickToolUse(out BetaToolUseBlock? tu)) { /* tool use */ }
}
```